# Glossary: availability and coverage values for Claude Code and Cowork under a BAA

Anthropic rates each Claude Code and Cowork feature twice for Claude Enterprise organizations that have applied the HIPAA configuration, the setting that extends the Business Associate Agreement (BAA) to local mode sessions. One rating says whether members can use the feature, and the other says whether the BAA covers it. Both need checking, since a usable feature may be uncovered, and only a Covered feature should process protected health information (PHI).

## Availability

**Available.** Members can use the feature with no action from an Owner. A feature inside Cowork or the Code tab of Claude Desktop becomes available after an Owner turns on Cowork or the Code tab.

**Off until an Owner turns it on.** The default is off, and an Owner can enable the feature in Organization settings.

**Not available.** The feature is off, and there is no setting that turns it on.

## Coverage under your BAA

**✅ Covered.** The BAA applies, so members can use the feature to process PHI. The value says nothing beyond that. Whether to allow a feature, bypass permissions mode for instance, is for the organization to decide.

**⚠️ Not covered.** Members can use the feature immediately or once an Owner enables it, but it falls outside the BAA. PHI stays out.

**❌ Not available.** The feature can't be used while the HIPAA configuration is applied, which leaves no coverage question to answer.